**I've been sorting our tunnels by whether they show the Beta badge. One says "Use connect tokens for this tunnel" and another lists a Beta token. Is the badge the right thing to go by?**

Go by the banner or the token, not the **Beta** badge. On a Claude Enterprise MCP tunnel's page in claude.ai, "Use connect tokens for this tunnel" or a **Beta token** covers two possible starting points. If the tunnel runs a `3.0.0-alpha` release of the Helm chart, follow the procedure for upgrading an alpha release. If it runs release 3.0.0 or later after an upgrade from alpha, use the normal upgrade to a new release. The same banner-over-badge rule applies to tunnels marked "This is a beta tunnel", which must be replaced.